`addMcpServer` and `addVaultId` are the two halves of an MCP connection in Claude Managed Agents (beta), and they belong to different objects in the Anthropic Java SDK. The first is called on the agent's builder and records only what the server is called and where it lives; no authentication is written there. The second is called on the session's builder and names a vault, the store that holds credentials for those MCP server URLs. A session may attach one vault or several.

```java
// on AgentCreateParams.builder()
.addMcpServer(BetaManagedAgentsUrlMcpServerParams.builder()
    .name("github")
    .url("https://api.githubcopilot.com/mcp/")
    .build())

// on SessionCreateParams.builder()
.addVaultId(vault.id())
```